**Q: What does the board-minutes skill in Anthropic's claude-for-legal repository actually do?**

It drafts minutes for board and committee meetings in your house format, meaning the layout and style your company already uses. The skill belongs to the corporate-legal plugin in Anthropic's claude-for-legal GitHub repository, and it learns that format from your seed minutes, the existing minutes you supply as examples. It auto-detects upcoming board and committee meetings on your calendar, asks you for the agenda and any slides or pre-read materials, and produces a complete draft. Written consents in lieu of meetings are covered by the same skill.